**Authentication for List Service Account Workspace Members**

List Service Account Workspace Members, the beta Claude API endpoint at `GET /v1/organizations/workspaces/{workspace_id}/service_accounts`, requires an OAuth access token that carries the `org:admin` scope. Admin API keys are not accepted by this endpoint, so holding one is not enough to list a workspace's service accounts. The token goes in the `Authorization: Bearer` header of the request.